**Checking Snapchat ad-set audiences**

Overlap, prospecting, retargeting and test design are the four things to be reviewed when Snapchat Ads ad-set audiences are run through one particular skill in the Claude marketplace on claude.com. An advertiser looking for that audience review will find it in the Snapchat Ads – Automations.app plugin, under the name snapchat-ads-audience-review.